An account opened through **Sign up for AWS (new)** needs the policy-exception step for Enterprise Frontier Safeguards (EFS, in beta) customer-owned storage. Such an account is a member of an AWS organization whose policies AWS manages. Among them is a resource control policy (RCP) called `ManagedAccountResourceControlPolicy`, whose `DenyAnyoneOutsideMyOrgAndAWS` statement denies outside principals, and Anthropic's account is one of those. Consult "Managed policies for your organization" in AWS's documentation before you try to change the policy.